**Q: My understanding is that Windsor.ai isn't officially tied to Instagram, TikTok or the other networks it plugs into. Have I got that right?**

You have, according to the company's listing for Windsor.ai for Social Media in the Claude marketplace. The listing puts it in one sentence: "Windsor.ai is independent and not affiliated with or endorsed by connected platforms." The platforms this connector links to are Instagram, Facebook, TikTok, YouTube, LinkedIn, Threads and Google Business Profile. So although Windsor.ai for Social Media reports on and posts to accounts on those services, the listing states that Windsor.ai has no affiliation with them and no endorsement from them.